`dashboard-design` is the component of the Allium plugin for Claude that builds and updates Allium Explorer dashboards. It does so with `set_dashboard`. The plugin's marketplace listing says to use it when the user wants a dashboard created, edited or laid out from Explorer queries. Allium itself is a plugin for querying blockchain data across 135+ chains.